# How to Position Instructions in a Long Prompt for Claude

The placement of an instruction matters along with its wording. A 2023 experiment by Stanford researchers measured this for large language models: a key fact was placed at different points in a long context window (all the material given to the model), and accuracy was best at the very start or very end. With the fact buried in the middle, accuracy dropped by more than 30%.

**Step 1: Pick out the instructions that matter most.** Separate them from reference material such as notes, transcripts and documents.

**Step 2: Put them at the edges.** The most important instructions belong at the beginning and at the end of the context. Do not count on the model weighting the material in between equally.

**Step 3: State hard constraints twice.** When a rule absolutely must be followed, write it early in the system prompt and restate it near the end of the context.

This layout applies the steps to a summarizing task:

```text
System prompt (start):
Write the summary in Spanish. This is required.
You summarize meeting notes for a product team.

Middle:
[meeting notes]

Near the end:
Summarize the notes above. Reminder: the summary must be in Spanish.
```

**Step 4: Keep refining.** Using the edges is where the skill begins, not its ceiling. With practice you can structure context in more sophisticated ways by considering where in the window each piece of information sits, what to include and what to cut, and how to stop critical instructions from sliding into the dead zone, meaning the under-weighted middle of the context. Every one of these techniques serves one goal, which is making it obvious to Claude what you actually need.